John Kennedy, formerly founder and CEO of Mesa (which Panorama acquired in 2023), gave a figure for chronic absenteeism in Anthropic's Panorama case study: "About 20% of students nationwide are now chronically absent, missing over 10% of school days, making coordinated support even more crucial." The case study presents his remark alongside its statement that the pandemic worsened the challenges districts face in identifying and supporting struggling students.